**When a model rejects an MCP server's name**

A request to the beta Claude Messages API can name an MCP (Model Context Protocol) server in two places: the `mcp_servers` parameter and `mcp_tool_use` blocks. If the model will not accept one of those names, the call fails with status 400. The remedy is a new name applied in every place the request mentions the server, followed by a retry. The error code for this case is `mcp_server_name_invalid`.